An old runbook at a parking-app company mentions a single company-wide switch that kept all Claude traffic in the United States. A newly hired developer, asked to update the runbook, needs to describe what exists today.

That switch was the legacy global routing opt-out, an organization-level setting that confined every request to US-based infrastructure. Claude's data residency controls replace it with two finer mechanisms:

- **Per-request control:** each API call can set `inference_geo` to `"us"` or `"global"`, on Claude 4.6 and later models.
- **Workspace controls:** `allowed_inference_geos` lists the geos a workspace may use, and `default_inference_geo` is the fallback when a request names none. Both are set in the Claude Console and enforce the policy across all keys in the workspace.

The runbook should now describe policy workspace by workspace, noting that a request for a geo outside the allowed list returns a 400 error.